Twenty-one tokens went in and 305 came out in the sample `claude-opus-5-6` exchange of the Claude Platform quickstart. A Messages API response states such counts itself:

```json
"usage": { "input_tokens": 21, "output_tokens": 305 }
```

Code that tracks them reads `usage.input_tokens` and `usage.output_tokens`. The same sample response shows two `null` values, under `stop_sequence` and `stop_details`, and the string `"end_turn"`, which is the value of `stop_reason`.